**Habit says release my own resources first and call `super` last. Same rule when shutting down a TypeScript computer toolset driver?**

No, reverse it. In the beta computer toolset of the Anthropic TypeScript SDK, a subclass of `BetaAbstractComputerToolset20260801` awaits the parent's `close()` before it touches its own connection:

```typescript
override async close(): Promise<void> {
  await super.close();
  await this.display.close();
}
```

`this.display` is your own wrapper around whatever controls the desktop, such as a VNC client or `xdotool`. Awaiting `super.close()` first ensures that no tool call is still using the desktop when that wrapper closes. With your usual order, a click or screenshot could still be using the desktop at the moment the connection goes away.